A maintenance supervisor notices one press stoppage logged as finishing before it began, and another whose written length doesn't match its clock times. She worries they will distort the list of worst machines.

The data-consolidate skill in Anthropic's Claude for Manufacturing plugin has a check for each case on `downtime_events`. The first row gets `end_before_start`, because its `ended_at` is earlier than its `started_at`. Its stated duration is not trusted, so its minutes are held out of every minutes total and the minutes ranking. The stoppage still counts as an event, and the exclusion is stated with the row.

The second row gets `duration_mismatch` if its stated duration differs from end minus start by more than a minute. Both figures are shown, and the minutes are held out the same way until the plant says which figure is right.